To keep a half-finished analysis intact across a pause, a Claude API continuation has to run where the earlier work ran. Otherwise the API uses a new container and any files written in the first part of the turn, by the code execution tool for example, are gone. The fix applies whenever a `pause_turn` response includes a `container`: return that container's ID in the continuation request.